Pull requests that get no Code Review run, and web sessions of Claude Code that members can't start despite an owner switching the product on, are both expected in a Claude Enterprise organization encrypting with its own key. Local sessions remain possible through Claude Code Desktop, which is off by default until an owner enables it in claude.ai under **Organization settings**, on the Claude Code page. These changes come with customer-managed encryption keys (CMEK).